**How long is the pause before the SDK tries again?**

*I'm fairly new to this. After a 429 from the Claude API, my TypeScript app sometimes resumes quickly and sometimes sits there a while. Is the delay fixed?*

It isn't fixed. Between attempts, the Anthropic TypeScript SDK waits as long as the response's `retry-after` header says. Without that header to go on, it uses a short exponential backoff, meaning a brief delay that grows from one retry to the next. Those two paths can account for the difference you noticed.

The pauses occur inside the call you awaited, so you don't need to sleep between the SDK's own attempts. With the default `maxRetries` of 2 there are at most two such waits per request.